"I turned it on two minutes ago, and Dev still doesn't have it," says Rachel, who administers Claude for an architecture practice on an Enterprise plan. She wonders whether she changed the wrong thing.

Her steps were probably right. To edit a custom role, an admin goes to Organization settings > Roles, clicks the role, updates its name, groups, capabilities, permissions, connectors, or models, and clicks "Save role." Role changes may take up to 15 minutes to take effect, and members may need to refresh their browser. Dev should wait and then reload the page.

The edit also reaches further than Dev, because all members in the groups assigned to that role are affected. If the feature never appears, Rachel can check that it is enabled at the organization level and that Dev's member role is set to "Custom."